**Q: I supervise a clinic that handles both housing and consumer matters. If I write a guide with `/build-guide` for each, can I skip the initial setup interview in Claude for Law School Clinics?**

No, `/build-guide` does not replace `/cold-start-interview`. Both are professor commands in Anthropic's Claude for Law School Clinics plugin, but they work at different levels. `/cold-start-interview` is the one-time configuration of the clinic: practice areas, jurisdiction, supervision style and the upload of the handbook or rules. `/build-guide` authors a guide for a single practice area and tunes the plugin's skills for it. That guide covers intake questions, review gates, cross-plugin checks and a pedagogy posture, which is one of assist, guide or teach.